**The `multiagent` setting that enables dynamic workflows**

Setting `multiagent` to type `multiagent_20261001` with `workflows` enabled turns on dynamic workflows for an agent in Claude Managed Agents (beta), letting it start background runs of many agents. The setting belongs to the agent being built through the API and is unrelated to the `Workflow` tool behind Claude Code's own dynamic workflows. A Python SDK example:

```python
agent = client.beta.agents.create(
    name="Document reviewer",
    model="claude-opus-5-6",
    system="When a task covers many documents, start a workflow run.",
    multiagent={"type": "multiagent_20261001", "workflows": {"type": "enabled"}},
)
```